**If submitting a message batch blows up, I don't want my whole script to crash. Is there a pattern for that?**

The Claude Cookbook's Python example for the Message Batches API (October 8, 2024) guards the creation call with `try`/`except`. When `client.beta.messages.batches.create` succeeds, the function returns the new batch's `response.id`; when it raises, the function prints the error and returns `None`. Adapted to accept the request list as an argument:

```python
def submit_batch(batch_requests):
    try:
        response = client.beta.messages.batches.create(requests=batch_requests)
        return response.id
    except Exception as e:
        print(f"Error creating batch: {e}")
        return None
```

The caller can then check for `None` before using the ID. This covers submission only; each request's own outcome appears later in `result.result.type`.